Hundreds of trial runs went into a pub-quiz generator before its developer liked the questions. He assumed each run's back-and-forth evaporated when the agent finished, so he never planned any cleanup.

His agent runs on Claude Managed Agents, Anthropic's beta feature for autonomous agents, and each run is a session: a running agent instance working on one task. Sessions are stateful resources, which means a session's transcript persists until the developer deletes it. Those trial transcripts stay around unless he removes them himself.

That persistence is why Managed Agents is not eligible for zero data retention (ZDR). A single exception exists: self-hosted Managed Agents under Legacy ZDR. If he wants old quiz drafts gone, deleting the transcripts has to become a deliberate step in his workflow.